**`forceLoginOrgUUID` and standard-deployment keys**

`forceLoginOrgUUID` is the exception to a rule in Claude Desktop on third-party (3P). The 3P app reads the same managed-configuration sources as standard Claude Desktop, but it ignores the keys scoped to standard deployments. `forceLoginOrgUUID` is the one key of that kind that isn't ignored, and it is connected with keeping a device on its managed profile.